**Q: My coordinator already delegates to lots of subagents. If it also starts a workflow run, do I need to reserve some of the session's child-thread slots for it?**

**A:** No reservation is needed. In Claude Managed Agents (beta), a session has a limit of 25 child threads, but threads that the server creates for a dynamic workflow run don't count toward it. They still resemble child threads in other ways: you can list, read and stream them, and their lifecycle events appear on the primary thread.

This exemption doesn't make a run unlimited. A run has its own thread limit, and a run that goes over it ends with `result.type` set to `"error"` and `result.error.type` set to `thread_limit_error`.